`messages=` and `system=` are the arguments of `client.messages.create()` that receive the contents of an old Text Completions prompt in the `anthropic` Python SDK 1.x. Text between `HUMAN_PROMPT` and `AI_PROMPT` becomes a `user` message. Instructions placed ahead of the first `HUMAN_PROMPT` move to `system=`. If the string alternated between the two constants over several turns, those turns become alternating `user` and `assistant` messages.

```python
# 0.x prompt string
prompt = f"Answer in one sentence.{HUMAN_PROMPT} What is a tide?{AI_PROMPT}"

# 1.x
message = client.messages.create(
    model="claude-opus-5-6",
    max_tokens=256,
    system="Answer in one sentence.",
    messages=[{"role": "user", "content": "What is a tide?"}],
)
```